**The `anthropic.test` span**

A span named `anthropic.test` is what a telemetry destination receives when someone tests it through the Claude API. It arrives with the destination's registered headers, and it is sent a single time: if that delivery fails, the span is not sent again. The caller gets the destination's answer back as a report. This behavior belongs to the beta Test a Telemetry Destination endpoint, `POST /v1/organizations/telemetry_destinations/{destination_id}/test`.